Reviewing his evaluation results, Ravi notices odd grades. The judge model counts companies that the agent merely mentioned while planning as wrong extra answers, and other verdicts don't match what the agent finally concluded. He has been feeding the judge everything Claude wrote.

When grading agentic search answers from the Claude Messages API, only the final answer should go to the grader. The Claude Cookbook's harness has Claude wrap that answer in `<result>` and `</result>` tags. The full response also contains planning prose and search summaries, and grading those inflates both false positives and false negatives. The cookbook's Python helper `extract_result_tag()` pulls out just the tagged answer:

```python
final_text = "".join(
    b.text for b in response.content if getattr(b, "type", "") == "text"
)
answer = extract_result_tag(final_text)
```

If the run uses server-side compaction, which summarizes long history, the custom summary instructions must preserve the `<result>` format instruction.